Repeated questions before Claude read or acted on a saved private-network site in the built-in browser were new behavior in Claude Desktop v6.28899.2 (2026-11-19). An administrator of a third-party (3P) deployment who saw people being asked again for such a site after that update could trace it to one key: the prompts appeared when `mcpPersistentAlwaysAllowEnabled` was `false`.